Ji-woo edits a campus magazine, and Claude keeps chiming in on the editorial Slack channel. She would rather not dig through settings pages during deadline week.

With Claude Tag she can change the channel's automatic replies by asking in the channel itself:

```text
@Claude only respond in this channel when someone @-mentions you
```

After the deadline, the opposite request brings unprompted replies back:

```text
@Claude respond to messages here even when nobody mentions you
```

Claude confirms each change. Both requests edit the channel's **How Claude participates** setting, so they affect the whole channel and not just Ji-woo's messages. The request fails in one case: if an Owner or a Claude Tag admin has set **Channel member edits** to **Block**, Claude declines, and Ji-woo needs to ask one of them to make the change.